**Why Claude can't replace a labeled document**

Replacing the content of a file could strip its Microsoft Purview sensitivity label. For that reason, a request from Claude in Claude Desktop to overwrite a labeled file is turned down when the file is in Word, Excel, PowerPoint, PDF, or MP4 format and Microsoft reports it as labeled. No setup is needed for this protection, and it holds even when no label list is configured. The local Microsoft 365 connector enforces it.